A developer who opens a new pull request does not have to configure anything to get it reviewed, because the review starts automatically. The condition is that an admin has already enabled the feature. That is how Anthropic describes the developer side of Code Review, the Claude Code feature generally available on Team and Enterprise plans.